Five values have to reach an Owner when a connector setting, and not edited metadata, will tell Claude where to sign members in to an MCP server behind a Claude Enterprise MCP tunnel. They are the issuer, the authorization endpoint, the token endpoint, an optional registration endpoint and the requested scopes. Collect them only after the authorization server has a tunnel route, and copy paths such as `/oauth/token` unchanged from that server's metadata. The setting that receives them is called **Tunnel OAuth configuration**.